**Packaging a repeated workflow in Claude Code**

When a multi-step operation comes up regularly, several teammates need it, or a team wants everyone to perform it the same way, Anthropic's guide to Claude Code subagents points to one mechanism. The workflow is written a single time and stored under `.claude/skills/`. Anyone can then run it by typing its name as a slash command in the form `/skill-name`, and Claude may also pick it up unprompted if the task fits its description. This mechanism is called a skill.